An agentic task on the Claude API runs as a series of turns, and every turn transmits the whole conversation accumulated so far. The payload includes the system prompt, the tool definitions and each prior turn. Early content is therefore sent over and over: in a task that lasts 40 turns, the first turn is sent 40 times. Requests keep getting larger as the task continues, because the newest turn is added to everything that came before it.